**One record for endpoint agents and claude.ai usage**

Claude Enterprise usage from claude.ai and Claude Desktop can appear, user by user, in the same record as the AI agents running on a company's endpoints. The tool that keeps this record is Origin, which reports which agents are on the fleet, their actions, and where AI spend is going. It takes the Claude Enterprise portion from the Claude Compliance API, and the Origin setup guide covers the integration.